Every few days another NDA lands on Diego's desk. He is a contracts attorney at a software reseller, and last week he spent a long chat getting Claude's review of one NDA exactly right: checking it against his playbook, correcting findings, adjusting the format. He dreads repeating those corrections for the next draft.

A skill in Claude solves this. Skills encode workflows, so similar tasks can be run later with the same process. Because Diego has already reviewed an NDA against his playbook and followed up until the review met his standards, he can save that process as a skill by asking Claude to do so in that same chat. Claude can then apply the same steps to the next NDA. If skills are off for him, he can reuse his first message instead.